**An access token isn't an API key, so can my agent have one?**

*I know about not handing over a Claude API key. My plan is a Claude API access token, stored in a vault, for my Claude Managed Agents agent.*

The rule covers that plan twice over. Do not give a Managed Agents agent an API key or an access token for the Claude API; both credential types are named. A vault, where an agent's credentials are kept, offers no exception, so moving the token there leaves it out of bounds. The environment makes no difference either: the guidance holds in any environment, whether networking is `limited` or `unrestricted`. Take the token out of the design. Managed Agents is in beta under the `managed-agents-2026-04-01` header.